# Post-incident review: a Claude API cache regression nobody noticed

*This is an illustrative scenario.*

**Summary.** A support assistant built on the Claude API used prompt caching, which reuses the start (the prefix) of a prompt when its bytes match an earlier request. Caching worked at launch. A later release added a dynamic field to the system prompt, and from then on every request missed the cache.

**Why no alert fired.** Alerts watched for errors, and there were none. A broken cache does not fail a request; it only raises the cost. The one reliable signal, the response `usage` object, was not being tracked.

**Detection.** An engineer reviewing spend sent repeated requests that should have shared an identical prefix. `cache_read_input_tokens`, the count of tokens served from cache, was zero each time. That pattern means a silent invalidator: something alters the prefix without any visible sign.

**Localization.** The zero did not point to a location. A cache read can land only on a position where an earlier request wrote a breakpoint, so the numbers collapse when the prefix breaks but do not say where. The engineer logged two rendered prompts and diffed their bytes, which exposed the new field. Cache diagnostics, an opt-in server-side comparison, can also localize the divergence on platforms that offer it.

**Pattern.** The incident has the typical shape of a caching failure, a regression after a good first implementation. Common triggers are:

- a new dynamic field in the system prompt
- a feature that rewrites conversation history
- a tool list that is no longer deterministic

Any of these can miss on every request and stay unnoticed for months.